A travel-itinerary service generates custom quality criteria for some trips on the fly, while standard packages share one fixed set. The developer wants to send fresh text in the first case and point to a stored document in the second.

Outcomes in Claude Managed Agents (beta) accept both. The criteria form a rubric, a markdown document that a grader scores the agent's artifact against. The `rubric` field of the `user.define_outcome` event takes inline text or a reference to a file uploaded through the Files API.

In Python, with `RUBRIC` as the markdown string and `rubric` as the object returned by `client.files.upload`:

```python
client.beta.sessions.events.send(
    session_id=session.id,
    events=[
        {
            "type": "user.define_outcome",
            "description": "Build a five-day Lisbon itinerary",
            "rubric": {"type": "text", "content": RUBRIC},
            # or: "rubric": {"type": "file", "file_id": rubric.id},
        }
    ],
)
```

The `text` form carries the markdown in `content`. The `file` form carries the uploaded file's ID in `file_id`.